**Comparison: product topics and field topics in the BCI webinar on Claude's Financial Analysis Solution**

Anthropic's on-demand webinar with British Columbia Investment Management Corporation (BCI) had four listed topics. They sort into two groups: those about what the product and its integrations do, and those about putting such tools to work inside an investment organization.

*Product topics.* The first, labeled "Remote terminal mastery," consisted of live demonstrations in which remote terminal capabilities were used to generate comprehensive Excel models, presentations and expanded analytical outputs. The second, "MCP ecosystem power," was a deep dive into financial MCP integrations. Anthropic says these integrations create seamless research workflows, and it also describes them as transforming research workflows.

*Field topics.* "Real business impact" covered examples from BCI, which uses Claude's Financial Analysis Solution and which Anthropic calls one of Canada's leading institutional investors. The examples concerned BCI's implementation of AI and its use of AI in investment processes. "Implementation best practices" addressed strategies, described by Anthropic as proven, for deploying advanced financial analysis solutions at scale.

The two groups differ in what they put in front of the viewer. The product topics dealt with capabilities: generated outputs in one case and integrations for research in the other. The field topics dealt with adoption, first through one institutional investor's experience and then through practices for large-scale deployment. Anthropic summed up the pairing by saying that the session "combines product innovation with proven implementation strategies from the field."